A fix to a research agent has been saved as a new version, yet the lead agent that delegates to it still shows the old behavior. In Claude Managed Agents (beta), this happens because the lead agent's configuration holds the research agent at its listed version. The lead agent needs an update of its own that resends the list, naming the research agent's new version or no version. The rule covers both lists where one agent can name another: `subagents.predefined_agents` and `workflows.predefined_agents`.